**A successful response is not proof that dropping was free**

Error rates alone cannot show what it costs to discard preserved `thinking` blocks on the Claude API, because the requests go through. The cost appears elsewhere: latency and answer quality may shift, cached prompt content stops being valid starting at the earliest dropped block, and extra output tokens may go to rebuilding reasoning that is no longer readable. When history changes each turn, that extra spending can recur each turn. Evals on the product's own workload should come before depending on the setting responsible, the beta `prefix_mismatch_behavior: "drop_block"`.